**Failed startup check: unenforced policies and your own rules**

A failed startup check in self-hosted Claude Managed Agents on Kubernetes means that a sandbox pod reached an address that should be blocked, so it didn't start. Two of the common causes:

- **Unenforced policies.** The network plugin has to enforce policies for the IP version of the logged address, IPv6 included.
- **A rule of your own.** One of your network policies or host firewall rules opens the address. Exclude sandboxes from that policy or rule.